Mateo, a DevOps lead, keeps a sticky note reminding him which permission setting each Claude Code conversation was using, so that he can set it again after a restart.

Often the note is unnecessary. Claude Code restores the permission mode a session was in, apart from certain exception cases, when you resume from a terminal without `-p` using one of these:

```bash
claude --continue
claude --resume <session-id>
claude --resume <name>   # when the name matches one session
```

To override the restored mode, Mateo passes `--permission-mode` or `--dangerously-skip-permissions`.

This rule applies when Claude Code loads the conversation from its transcript. Resuming through the session picker, through `/resume`, or with `claude -p` follows separate rules, and a background session that is still running keeps the permission mode it is in when he opens it.